Naming a Skill in a request is only part of the setup for a developer calling Claude through the Messages API. Skills execute inside a container that belongs to the code execution tool, so that tool has to be included in the request as well. The naming itself takes two fields for every Skill, `type` and `skill_id`. Those entries go in `container.skills`, the place where a Messages API request lists its Agent Skills.